**Can't find a time zone option in Claude Code's `/config`. Where is it?**

It isn't in that menu: `/config` has no row for `timeZone`, the Claude Code key that shows interface times in a zone other than your system's. You set it by editing a settings file, and any of the four kinds accepts it. Those are the user file `~/.claude/settings.json`, the project file `.claude/settings.json`, the local file `.claude/settings.local.json`, and the managed settings deployed by your organization. The value is an IANA time zone name:

```json
{
  "timeZone": "UTC"
}
```

Check your version as well, since the key requires Claude Code v2.1.257 or later.